Developers who write in Rust and want to build with Claude using typed requests and responses gained an Anthropic library for that purpose on December 16, 2026. On that date Anthropic's changelog carried the announcement "Rust SDK for the Claude API is now available", marked Beta. The library, an SDK (software development kit) named the Rust SDK for the Claude API, launched in public beta.